Pulling the right seasonality benchmarks depends on knowing a business's category, and a QuickBooks profile may have `Industry` missing or set to "Unknown". To catch this, Claude checks the field with `company-info`, asks the owner for the industry when it is absent or unknown, and writes the answer back through `quickbooks-profile-info-update`. Owners using PayPal or Square skip this, because neither needs profile setup. This QuickBooks-only pre-flight check is the first workflow step of the content-strategy skill in Anthropic's Small Business plugin.